Approving a custom tool's call and carrying it out are separate steps in Claude Managed Agents, and both fall to the client. Suppose an `agent.custom_tool_use` event arrives with `evaluated_permission === 'ask'` and the application allows it. Execution remains the application's job afterward, because the only thing it has sent so far is the permission decision, `user.tool_confirmation`.